**Claude in Discovery Research: What Life Science Customers Report**

Anthropic presents its life sciences offering as Claude for Life Science Teams, with the tagline "Chase the science that was out of reach." Anthropic's claim is that Claude works through problems alongside a team, with full citations and audit trails, from the first hypothesis to the final submission. Several customer statements on the offering's page, at claude.com/solutions/life-sciences, concern the early, research end of that span.

The first task is reading the literature. One company that develops medicines said it connects Claude to trusted resources such as PubMed, using MCP as the link. By its account, literature reviews that once took days are now being accelerated, and its teams are freed to focus on advancing science and technology.

Computational work is a second task. A customer called Opus 4.5 "an incredible model and a great choice for computational biology" and gave three reasons: in its view the model is excellent at coding, at reasoning about biology and at understanding scientific figures. The Broad Institute described agents for research as well. It has been working closely with Manifold on Terra Powered by Manifold, the next generation of the Terra.bio platform, and it said the AI agents built on Claude among those upgrades let scientists carry out tasks at an entirely new scale and efficiency.

Laboratory work is the third. Genentech said Claude is helping it reshape day-to-day scientific research and lay the foundation for the autonomous labs of the future. It described bringing Anthropic's frontier reasoning models into its lab workflows in order to build infrastructure for "autonomous, closed-loop discovery," so that its scientists can design, execute and iterate better and faster.